The first user message UUID (`message.uuid`) is the checkpoint to capture for most uses of file checkpointing in the Claude Agent SDK. Rewinding to it restores the tracked files to their original state. An app is not limited to that one restore point: by storing several checkpoint UUIDs, one for each prompt that starts a turn, it can rewind to intermediate states as well.